**`speed: null` in client-side fallback**

Client-side fallback is the Claude SDK's refusal fallback middleware, which retries a refused request on another model from your client. On a fast mode request, set `speed` to `null` on each fallback entry, not to `"standard"`. The `null` removes `speed` from the retry, which then runs at standard speed. In the Python SDK it looks like this:

```python
BetaRefusalFallbackMiddleware([{"model": "claude-opus-4-8", "speed": None}])
```